**`allowedPluginMcpServers`: local servers and the empty list**

`allowedPluginMcpServers`, the Claude Desktop on 3P key that admits plugin MCP servers into Code sessions by URL match, never admits a local (stdio) server from a marketplace plugin or from a plugin that a user installed. Only servers of those plugins whose URL matches an entry can connect. When the key is set to an empty list, none of those plugins' servers is admitted, local or remote.